**Q: I'm moving from Zoom's Component View to Client View. The join options are identical, so I can paste them over unchanged, correct?**

Not quite. The examples in the Zoom plugin's Embed Meetings guide, from Anthropic's knowledge-work-plugins repository, differ in two ways between these Zoom Meeting SDK web modes. Component View, which embeds the meeting in a DOM element, spells the parameter `password` and calls `client.join()` with `await`. Client View, the full-page mode, spells it `passWord` with a capital W, and `ZoomMtg.join()` takes `success` and `error` callbacks.

```javascript
// Component View
await client.join({
  sdkKey: SDK_KEY,
  signature: signature,
  meetingNumber: '123456789',
  password: 'password',
  userName: 'John Doe',
  userEmail: 'john@example.com'
});

// Client View
ZoomMtg.join({
  sdkKey: SDK_KEY,
  signature: signature,
  meetingNumber: '123456789',
  passWord: 'password',
  userName: 'John Doe',
  userEmail: 'john@example.com',
  success: (res) => { console.log('Joined meeting', res); },
  error: (err) => { console.error('Join error', err); }
});
```